**Migration guide: moving a diagnosed follow-up turn to streaming (Python SDK)**

An app that already sends the `diagnostics` object on blocking Claude API calls can stream its replies and still use cache diagnostics, the feature that reports where a request diverged from the previous one. Three things need attention.

**The method.** Replace `client.beta.messages.create(...)` with `client.beta.messages.stream(...)`. Both sit in the SDK's beta namespace, which is where the `diagnostics` argument goes even though the feature is stable.

**The arguments.** They carry over unchanged. Here `client` is an `anthropic.Anthropic()` instance, `SYSTEM` is the first turn's system prompt, and `r1` is the response to a first turn that included `diagnostics`. The second turn repeats the model, system prompt and `cache_control`, replays the history with `r1.content` as the assistant message, and points at `r1.id`.

```python
with client.beta.messages.stream(
    model="claude-opus-5-6",
    max_tokens=1024,
    cache_control={"type": "ephemeral"},
    system=SYSTEM,
    messages=[
        {"role": "user", "content": "Summarize section 1."},
        {"role": "assistant", "content": r1.content},
        {"role": "user", "content": "Now summarize section 2."},
    ],
    diagnostics={"previous_message_id": r1.id},
) as stream:
    for text in stream.text_stream:
        print(text, end="", flush=True)
    print()
    r2 = stream.get_final_message()

diagnostics = r2.diagnostics
if diagnostics is None:
    print("No divergence detected.")
elif diagnostics.cache_miss_reason is None:
    print("Comparison still pending.")
else:
    print(f"cache_miss_reason: {diagnostics.cache_miss_reason.type}")
```

**The result.** In a stream, the complete `diagnostics` field arrives on the `message_start` event. The code above prints the text first and then reads the field from the message that `stream.get_final_message()` returns.

Keep both guards from the blocking version. With a previous `id` supplied, an `r2.diagnostics` of `None` means that no divergence was found. A `cache_miss_reason` of `None` says only that the comparison is pending, so it must not be logged as a clean result.